**Keeping automatic model fallback alive with a custom picker list**

Claude Code can switch to a fallback model when a model is unavailable or a safety classifier flags a request. An administrator who replaces the `/model` picker's built-in rows should include the provider's IDs for the fallback versions to preserve that behavior. With Opus unpinned, that means versions such as 4.8, 5, and 5.5; with Sonnet unpinned, 5 and 5.5. Other unpinned models also use provider IDs, and pinned ones use aliases like `opus`. All of these entries belong in the `options` field of the `modelPicker` managed setting.